A map-tiles company renamed a repository, then trimmed an unrelated entry from the list Claude can write to. Its developer assumed that any update would refresh the recorded names, and wants to know whether the old name is still on record.

A Claude Tag Bundle, which grants Claude access in Slack, stores each repository's name as it was at the last change to the list holding it. That stored name affects when the Claude Tag API (beta, Claude Enterprise organizations only) accepts a former name, which can grant access to whatever took it. Some requests leave stored names alone. One that changes nothing never updates them. One that only removes entries doesn't update them if the organization stores data outside the US, or if it uses, might use, or couldn't be checked for a customer-managed encryption key (CMEK). The developer's removal-only request depends on those conditions.